Claude 4.5 models are the one model group that Claude Managed Agents does not run with adaptive thinking. For an agent on one of them, Managed Agents applies extended thinking, a mode in which Claude thinks against a token budget, and it fixes that budget at a size the developer can't change. Agents on other models receive adaptive thinking, where Claude determines whether and how much to think. Since an agent has no `thinking` field, the model alone decides which mode applies.